**Q: I thought batch jobs on the Claude API had no rate limits since they run in the background. True?**

False. The Message Batches API has rate limits of its own, and they come in two kinds: limits based on HTTP requests, and limits on the number of requests waiting to be processed. A pipeline that submits a lot of batch work has to account for both.

What batches leave alone is your Messages API allowance. Using the Message Batches API does not affect rate limits in the Messages API, so a large asynchronous evaluation run doesn't draw down the limits that your synchronous Messages calls depend on.